**How did RileyBot get to work with kids under 13? Did Anthropic review it?**

Anthropic did review it, according to Adam Webster, the architect of RileyBot, a K-12 learning assistant powered by Claude. In Anthropic's case study he said the company "immediately had its trust and safety team evaluate and approve our use case," and that it provided clear guidelines for working with students under 13. Webster described the effect by saying, "That opened up a whole new generation of learners." The evaluation and approval he describes were of RileyBot's own use case.